**Q: Sometimes a customer asks us something nobody has ever written down. Is there room in Anthropic's customer-research skill for an educated guess, or does it only deal in documents?**

There is room, under a condition. The customer-research skill in the customer-support plugin defines Tier 5, the last of its five search tiers, as inferred or analogical evidence, to be used when direct sources don't yield answers. It has three forms: similar situations, meaning how similar questions were handled before; analogous customers, meaning what worked for comparable accounts; and general best practices, meaning industry standards and norms. The skill rates this tier's confidence as Low and tells Claude to "Clearly flag as inference, not fact."